**Self-check quiz: prompt caching under a fixed thinking budget**

These questions concern Claude Sonnet 4.6 running extended thinking, the mode that sets thinking type `"enabled"` and a `budget_tokens` value. The conversation has a cache breakpoint in its first message.

**1. The opening request uses a budget of 4,000 and writes 1,370 tokens to the cache. What does a follow-up with the same budget do?**
In the measured conversation it read all 1,370 tokens from the cache and wrote 0.

**2. A third request doubles the budget to 8,000. How much does it read?**
It read nothing. The same 1,370 tokens were written a second time.

**3. Would a smaller budget have kept the hit?**
No. Any change to `budget_tokens`, up or down, makes cached messages miss. Cached tools and cached system prompts can miss too.

**4. Can a request with `max_tokens: 0` warm the cache for the new budget ahead of time?**
It can't. Extended thinking answers `max_tokens: 0` with a 400 error, which makes cache pre-warming impossible in this mode.

**5. Does the budget of 8,000 cap thinking at 8,000 tokens?**
It doesn't. Claude Sonnet 4.6 may stop short of that figure or pass it, and `max_tokens` is the limit that holds.

**6. Is extended thinking the recommended mode on this model?**
It works but is deprecated on Claude Sonnet 4.6, as it is on Claude Opus 4.6, and both models offer adaptive thinking and effort. The `interleaved-thinking-2025-05-14` beta still makes Sonnet 4.6 think between tool calls, but that use is deprecated in favor of adaptive thinking. On Opus 4.6 the beta has no effect, and only adaptive thinking interleaves.